**Our Claude SAML app now sends a custom attribute with everyone's current address. Can I flip all primary emails to the new domain tonight?**

Do two things first. Change the primary email for just two or three test users, have them sign in to Claude with Google Workspace SSO, and confirm their chats are there. Next, turn on Require SSO for both the old and the new domain. Without it, users who sign in another way with their new address land in a new, empty account.

After that, change the primary email for everyone else and keep their old addresses as aliases. This sequence doesn't work for organizations using Google directory sync (SCIM), which always sends the primary email.